**What are "dynamic workflows" in self-hosted Claude Managed Agents? I have a few hundred documents to review and wonder if they're relevant.**

They fit that job. With dynamic workflows, an agent handles a large task by writing a script that starts many agents and then combines what they return. For your case, the agent might write a script that starts one agent for each document and merges the reviews.

Your self-hosted Claude Managed Agents server executes that script in the background, and each such execution is called a workflow run. The agent is the author of the script. Dynamic workflows are in beta.